Which identifier does an equity implied volatility surface need in the LSEG Financial Analytics Plugin? Equities and indices are supported via RIC, while futures are supported via RICROOT, and the tool is `equity_vol_surface`. Currency volatility is handled separately, with a surface generated by the SABR model across tenors and delta strikes. That FX tool, which shares the `~~volatility` category on the LFA MCP Server, is `fx_vol_surface`.